Read requests for Bundles in the Claude Tag API (beta, Claude Enterprise organizations only) skip the checks applied to organizations with restricted changes, the organizations that can't add repositories, plugins, credentials, or domain entries. The one caveat concerns customer-managed encryption keys (CMEK): an organization that uses such a key can get a `403` with no `error_code` on any request, and that includes reads.